**Runbook: rotating the secret on a Claude Tag Bundle credential**

Use this procedure when a token, password, or key has to be replaced. It relies on the Claude Tag API, which is in beta and open only to Claude Enterprise organizations. Updates go to `POST /credentials/{credential_id}` under `https://api.anthropic.com/v1/organizations/claude_tag/bundles/{bundle_id}`.

**Before sending.** Read the credential and note `auth.type` and `read_only`. An update to a read-only credential fails with `400` and `credential_read_only`.

**Build the body.** Put the current `type` in `auth`. It is mandatory whenever `auth` is present and can't be altered; a different type calls for deleting the credential and adding a new one. Beside it, place the new secret, which overwrites the stored one:

| Type | Secret fields | Effect on the rest of `auth` |
| --- | --- | --- |
| `bearer` | `headers`, listing every header with its value | Whole object replaced |
| `basic` | `username` and `password` | Whole object replaced |
| `gcp_service_account_key` | `key` | Unsent fields kept; `null` resets an optional field |
| `oauth2_jwt_bearer` | `private_key` | Unsent fields kept; `null` resets an optional field |

For a `bearer` credential with one header:

```json
{
  "auth": {
    "type": "bearer",
    "headers": [{"name": "Authorization", "value": "Bearer YOUR_TOKEN"}]
  }
}
```

**Leave out what stays the same.** Omitted fields keep their values. Sending `display_name` renames the credential, and sending `allowed_hosts` or `path_prefixes` swaps in the entire list, so include any entries you want to retain.

**Batch other changes with the rotation.** Two kinds of edit need the secret anyway: those that let the credential match new requests, such as adding or replacing a host, and those that change an `auth` setting such as `scope` or `token_endpoint`. Without the secret they return `400` with `credential_auth_required`.